No one reads the chat during a scheduled weekend job that tunes a Claude-powered meeting-minutes writer. The round-by-round updates the developer normally sees in conversation have nowhere to go, and he considers piping output into a spreadsheet.

Claude's eval hill-climbing loop already keeps that record in a file. After every round of changing the app and rerunning the eval, the status table, a markdown table with one row per round, is written at the top of `narrative.md` and kept current. This table is the per-round record, and it is on disk even when the run is headless. Chat carries a one-line headline for each round, such as "v3 test 0.71 -> 0.74, change: <one line>". On Monday the developer opens `narrative.md` and finds every finished round in the first lines of the file.